Rafael, a backend developer trying Claude Code, needs to install some packages, run his test suite and create a database migration. He looks for dedicated tools for those jobs, finds none, and concludes that Claude Code cannot help.

That conclusion is mistaken. Claude Code does not have specialized tools such as "install dependencies," "Run Tests," "Create Migration" or "refactor code." It has generic tools instead: `bash` runs any command, `read` reads any file, `write` creates any file, `edit` modifies files, `glob` finds files and `grep` searches file contents. Claude figures out how to use these basics to accomplish the complex tasks.

Rafael can state what he wants done and let Claude choose the combination. Because the tools are abstract, Claude Code handles countless programming scenarios that its developers never explicitly planned for.